**Reading Claude Code's live sessions from a script**

A status bar, a session picker or tmux-resurrect needs a machine-readable list of the Claude sessions that are currently live. Claude Code has offered one since release 2.1.145, through a flag on the agents command:

```bash
claude agents --json
```

For people watching instead of scripts, that release put the number of agents awaiting input into the terminal tab title. Someone working in another window can glance at the `claude agents` tab and see that an agent is waiting.